**A lab machine with no package server of its own**

A technician in a microscopy facility wants Claude to process images on the workstation beside the microscope. Nobody has ever configured a package server on it, although an Owner of the facility's Team plan saved an organization package mirror for Claude Science.

If he connects the workstation to Claude Science with remote control, it can use the mirror the Owner saved, because it doesn't have its own. When he connects, the terminal names the mirror and shows where to save his login, so he should read that output.

This doesn't guarantee that every install comes from a mirror. On machines connected with remote control, packages may still come from public sites, for example if a machine's own mirror isn't reachable when Claude Science starts.